**Q: I've used a few legal workflow tools with fixed menus. Is the closing list of options in claude-for-legal's launch-review skill always the same set?**

It isn't fixed. The next-steps decision tree that ends a review from the product-legal launch-review skill has five default branches: draft the X, escalate, get more facts, watch and wait, and something else. In the skill's words, those defaults "are a starting point, not a lock-in." Claude is told to customize the options to what the launch review just produced, so the branches shown can differ from the five defaults. Whichever options appear, the lawyer picks among them. The skill is part of the product-legal plugin in Anthropic's claude-for-legal GitHub repository.